**Q: Working in the Java SDK and I can't find `safeguards_storage` or `transcripts_storage` anywhere. A teammate on Go has the same problem. Were they removed?**

They exist under each language's own casing. These two fields attach a bucket to a workspace for Enterprise Frontier Safeguards (EFS) through the Claude Admin API.

In the Java and PHP SDKs, `transcripts_storage` is `transcriptsStorage` and `safeguards_storage` is `safeguardsStorage`. The C# and Go SDKs capitalize the first letter, so your teammate wants `TranscriptsStorage` and `SafeguardsStorage`.

Whichever spelling applies, when you turn on EFS in a workspace already linked to a customer, point both fields at the same bucket and turn off Anthropic Human Review in that same request.